**Output formats of `get_current_datetime`**

`get_current_datetime` is an example Python tool function for Claude on Google Cloud's Vertex AI that returns the current date and time, formatted by its `date_format` argument. The default format string, `"%Y-%m-%d %H:%M:%S"`, produces output like "2024-03-15 14:30:45". Passing a different format string customizes the result, yielding just the time or a written-out date:

```python
# Get just the time
get_current_datetime("%H:%M")  # Returns "14:30"

# Get a different date format
get_current_datetime("%B %d, %Y")  # Returns "March 15, 2024"
```